**Structured logs from the Claude apps gateway**

An operator who wants the Claude apps gateway's operational logs as structured records can have each line written as a JSON object. Those objects carry three things: the severity, the time, and the message. The switch is set in the environment of the gateway process, next to the separate verbosity setting `CLAUDE_GATEWAY_LOG_LEVEL`. To turn JSON output on, give the format variable the value `json`:

```
CLAUDE_GATEWAY_LOG_FORMAT=json
```